# Design note: a member table fed by the Claude Compliance API

An internal directory tool needs one row per organization member. Its input is the List organization users endpoint of the Claude Compliance API, `GET /v1/compliance/organizations/{org_uuid}/users`, whose `data` array holds objects with five fields.

**Key.** Rows are keyed on `id`, the user identifier, which is a tagged ID that looks like `user_01WxYzAbCdEfGhJkMnPqRsTu`. The `email` and `full_name` fields are defined as the user's current address and current full name, so the tool overwrites those columns on each refresh and doesn't use them as keys.

**Timestamp.** The column for `created_at` is named `account_created_at`. The value is the user account creation time in date-time format, for example `2025-03-12T18:22:41.123456Z`. It should not be read as the join date, even though the endpoint sorts its list by organization join date.

**Role.** `organization_role` is stored in a column named `built_in_role`. The name reflects what the field means: the built-in role within the organization, which is separate from any custom RBAC (role-based access control) roles that the user may also have. If the tool ever tracks custom roles, they belong in their own column or table.

The role column must accept all 11 values that the endpoint can return:

- `admin`
- `billing`
- `claude_code_user`
- `developer`
- `managed`
- `membership_admin`
- `owner`
- `parent_org_admin`
- `parent_org_owner`
- `primary_owner`
- `user`

Several of these names share a word. A filter should compare whole strings, because a substring match on `owner` would also catch `primary_owner` and `parent_org_owner`.